**Rust SDK: no runner to iterate or run to completion**

Anthropic's Rust SDK ships without the tool runner, the beta helper that other SDKs offer for executing Claude's tool calls and managing conversation state. As a result, Rust has nothing corresponding to looping over a runner or to calls like Python's `until_done()` and Go's `RunToCompletion`. Rust code uses the manual loop, handling tool calls, tool results and the conversation itself.